A developer at a food delivery company builds a controls dashboard and wants a "signed off by" column beside each result. The key in use holds only `read:compliance_org_data`, enough to fetch results but not to read who signed.

The Compliance API's Security posture endpoint, which reports how Claude settings stand against Anthropic's recommended controls, has a field for this. Where the endpoint returns it, `attested_by` holds the user ID of the person who attested, meaning the person who recorded a statement about the control.

Reading it takes one of two scope sets: both `read:compliance_org_data` and `read:compliance_user_data`, or `read:org_audit`. A key with either set can read `attested_by` even for attestations made before you had access. Adding `read:compliance_user_data` fills the column where the field is returned, and the dashboard should allow rows with no attester.